**Q: We actually want a different key on our Google Cloud Storage bucket. Can I just spin up a fresh bucket today?**

Our bucket is customer-owned storage for Enterprise Frontier Safeguards (beta) on Claude Platform, and my plan was to start over with a new name.

**A:** Talk to your Anthropic account team first. That step comes before you register a new bucket under a new name and before you apply a new setup file from a new, empty folder. The same order applies if the default key was changed and you can't set it back. Editing the existing bucket's default key isn't the answer, because each attach checks it against the key the bucket had at activation.